"Is this turn routine or hard?" is a question that needs an answer before a Claude API request can be given extra effort. A writing tool with separate buttons for "fix typos" and "restructure the argument" knows the task type and can answer directly. A free-form chat box can't, so a classifier decides, and its wait and its mistakes are included when the gain is measured. Either answer then drives per-message effort, which lifts the level only on the hard user turns.